**Watch the database step live, not after lunch**

The maintainer of a fitness-coaching service starts a rollback on Kubernetes, steps away, and plans to review any errors on returning. That habit can leave nothing to review.

In self-hosted Claude Managed Agents, the migration is the database schema change that runs as a Kubernetes Job before the servers start. Its log can disappear when the Job stops retrying. During either an upgrade or a rollback, read it while `helm upgrade` is still waiting, using another terminal:

```bash
server=$(kubectl -n cma-server get deployment -l anthropic.com/role=server -o jsonpath='{.items[*].metadata.name}')
kubectl -n cma-server logs job/$server-migrate
```

The first line stores the server Deployment's name, and the second prints the migration log. If an upgrade has failed and the log is already gone, rerun `helm upgrade` and read the log while Helm waits.